**Asking Claude for a very long output from Python**

Generating a lengthy report in one call means a longer-running request. Sent without streaming, it is exposed to networks that might close connections after they sit idle for a while, and the result can be a failure or a timeout with nothing received from Anthropic. Avoid pairing a large `max_tokens` value with a non-streaming call in the Anthropic Python SDK; the option to consider for such work is the streaming Messages API.